Audio raw data callbacks that do not work in a Linux application built on Zoom's Video SDK can come from a missing dependency. According to the Zoom plugin's video-sdk skill, in the anthropics/knowledge-work-plugins repository under `partner-built/zoom-plugin`, those callbacks fail when PulseAudio is absent. Raw audio functions in the Zoom Video SDK for Linux depend on PulseAudio being present.